The CloudBees Unify MCP Server, a Claude marketplace connector for the CloudBees Unify DevSecOps platform, offers AI agents a range of tools, such as `automation_rerun`, `branches_list` and `flag_configuration_get`. Access to those tools can be scoped per request. According to the listing, scoping means that an agent receives only the tools relevant to its task.